**Where does a progress update sit in a Claude API response's content array?**

*Is it tacked onto the reasoning?*

No. On supported models such as Claude Fable 5.2, a progress update (beta), the note Claude writes before a tool call, is a separate `thinking` block with its own signature. It follows any reasoning block and directly precedes the `tool_use` or `server_tool_use` block it introduces. With `display: "updates"` and the `thinking-display-updates-2026-08-18` beta, a typical array has an empty reasoning block, the update, then the tool call:

```json
{
  "content": [
    {
      "type": "thinking",
      "thinking": "",
      "signature": "EqMBCkYICxIM..."
    },
    {
      "type": "thinking",
      "thinking": "Tokens in auth.py last an hour. Checking whether session.py refreshes them.",
      "signature": "Es8CCkYICxIM..."
    },
    {
      "type": "tool_use",
      "id": "toolu_01A09q90qw90lq917835lq9",
      "name": "read_file",
      "input": { "path": "session.py" }
    }
  ]
}
```